**Writing a plugin's installation setting after 2026-12-14 (C#)**

To write a plugin's installation setting through the beta interface, callers use update, which replaced the name set for both the SDK method and the CLI command and matches the non-beta name. The setting's target no longer offers an `organization_member` variant. Requests from the beta plugins methods also go out without `ce-plugins-2026-09-01`, a beta header that the API stopped needing. All of this accompanied the arrival of non-beta support for plugins and plugin marketplaces on 2026-12-14, in version 13.21.0 of the Anthropic C# SDK.